Acquirers typically offer 20-40% above where a target's stock traded before the deal became public. The baseline, called the unaffected price, is the share price 1-2 days ahead of the announcement; subtracting it from the offer price and dividing the difference by that same unaffected price gives the percentage. The result is the control premium, and both the formula and the 20-40% range come from the precedent transactions guidance in `valuation-methodologies.md`, part of the initiating-coverage skill in Anthropic's anthropics/financial-services GitHub repository.